An orchard's irrigation assistant on Claude Mythos 5.2 begins each session with soil-reading tools. When the pump controller's MCP server comes online a few minutes later, the code merges the valve tools into the request's tool list, and the session hits trouble.

The merge is the cause. Claude Mythos 5.2 has preserved thinking, and the Claude API's prefix check compares each returned thinking block with the `system`, `tools`, and messages that preceded it. Adding a tool to `tools` mid-conversation fails that check for the thinking already there. So does removing a tool, rewording one, or gaining tools because an MCP server connected. The fix has two parts. The code stops changing `tools` and sends the copy built at the start of the conversation. It then adds or removes tools in a system message, a `role: "system"` entry in `messages`, so the valve tools arrive without disturbing earlier content.